**Two ways to write the same message**

Lena, a junior developer at a travel agency, is reviewing two services that call the Claude API. One sends each message's text as a plain string, and the other wraps it in a list of objects. She opens a ticket asking which service is wrong.

Neither is. In a Claude API input message, `content` can be a single string or an array of content blocks, where each block has a specific `type`. A string is shorthand for an array holding one block of type `"text"`. These two messages are equivalent:

```json
{"role": "user", "content": "Hello, Claude"}
```

```json
{"role": "user", "content": [{"type": "text", "text": "Hello, Claude"}]}
```

Lena can close the ticket. Both forms are also valid in the `messages` parameter of the beta token-counting endpoint, `POST /v1/messages/count_tokens`.